The work-along companion is a rollout plan supplied with Claude Academy's course on deploying Claude Enterprise. Learners fill it in lesson by lesson. It can be downloaded in two formats, an editable Word document and a fillable PDF, and both contain the same plan. The result of the course's intake questionnaire, which flags the rollout decisions needing extra attention, can be copied into the companion under the section for Lesson 2.